HIPAA eligibility and Zero Data Retention are separate matters for Claude workspaces. A workspace can have Zero Data Retention and still be closed to protected health information (PHI). That is the case for Enterprise Frontier Safeguards (EFS), which Anthropic offers in beta: it falls outside the customer's Business Associate Agreement (BAA) and is not a HIPAA-eligible service, so requests containing PHI must not go to an EFS workspace.